A list call such as `GET /v1/compliance/activities` names no individual resource, yet it can still fail with 404 on Anthropic's Compliance API. That happens when the request has no key or a key type the API doesn't accept. The reply is the same one a nonexistent path gets, so status, type and message cannot separate a mistyped URL from a credential problem. Changing a resource ID makes no difference either. This response is the `not_found_error` whose whole message is `Not found`.